`agent_id` in Claude Code's Agent results changed meaning for in-process teammates in version 2.1.290. It now holds the teammate's agent ID, while the `name@team` address stays in `teammate_id`. In the same release, TeammateIdle hooks stopped firing from a teammate's subagents or forks. The release before it, 2.1.289, had added `agent.spawn` for teammates, one agent id across plugin hook events, and idle and waiting states in this call:

```
$.agent.list()
```